**When to export Claude for M365 data**

A Claude for M365 export copies data that the add-in keeps on the user's device, and it should run before any of these events:

* The device is rebuilt, reimaged or handed to another person.
* Someone clears the Office add-in cache on Windows.
* Roaming-profile or FSLogix cleanup runs against the user's profile.
* A browser policy such as `ClearBrowsingDataOnExit` is applied to the device.

The cache case exists because the add-in's storage shares the `Wef` folder with the manifest cache, so deleting that folder destroys chat history together with the manifest.